**Adding an organization skill or dropping a colleague's skill in Claude**

To start using a skill (a workflow and knowledge package) that your Team or Enterprise organization offers, install it from the organization's directory. The route begins in Cowork's left sidebar with "Customize," or "Explore" if you have the new look. The "+" button opens the directory, and its Skills tab offers "Install" for the skill you pick. A skill that a colleague sent you directly needs no directory: you can switch it off whenever you like or delete it from your list, where it sits under "Shared with you."